Only two kinds of cells may contain typed-in numbers when Claude fills out an Income Statement, Balance Sheet and Cash Flow template: historical actuals, and the assumption drivers in the Assumptions tab. Projections, roll-forwards, linkages and subtotals all have to be Excel formulas, so `ws["D15"] = "=D14*(1+Assumptions!$B$5)"` is acceptable and `ws["D15"] = 12500` is not. The rule is called "Formulas over hardcodes", and the 3-statement-model skill in Anthropic's anthropics/financial-services repository treats it as non-negotiable.